Deleting all versions of a file is how you remove it at once from an Amazon S3 bucket that serves as customer-owned storage for Enterprise Frontier Safeguards (EFS), which is in beta. An ordinary delete leaves something behind, because the file stays as an earlier version. The same is true of a file that was replaced or that expired.